**Incident review: a `null` interval left an agent without its memories**

*Context.* A TypeScript service runs Claude Managed Agents (beta) sessions in self-hosted sandboxes, one container per session. The SDK's `EnvironmentWorker` downloads each attached memory store and syncs it on an interval.

*What happened.* Work items began failing after a change to the spawn script stopped forwarding `ANTHROPIC_WORK_SECRET`. That failure is by design: with memory support enabled, a work item lacking a `secret` for a session that has stores fails instead of proceeding without memory. An engineer who also wanted fewer memory-store requests set `memorySyncIntervalMs: null`. Sessions then ran, but no store was present.

*Cause.* `null` is not a slower interval. In TypeScript it disables memory support entirely, as `None` does in Python and a negative duration does in Go. Stores are neither downloaded nor synced, yet the session's system prompt still describes them. The setting is appropriate only for workers whose sessions never attach stores.

*Fix.* The spawn script forwards the secret again, and the entrypoint no longer sets the option:

```typescript
const controller = new AbortController();
process.once("SIGTERM", () => controller.abort());
process.once("SIGINT", () => controller.abort());
await new EnvironmentWorker({ client, workdir: "/workspace", signal: controller.signal }).handleItem();
```

Both handlers abort the controller whose `signal` the worker receives, so a stop request becomes cancellation.

*Follow-up on request volume.* The interval is the real lever. `memorySyncIntervalMs` is measured in milliseconds, defaults to 15 s and has a floor of 5 s. Shorter values narrow the stale window and cost more memory-store requests, so the team will choose a number by weighing freshness against traffic.